Fine-grained tool streaming has general availability, not beta status, on Claude Models on Google Cloud (Anthropic managed), the Google Cloud platform run by Anthropic. One pitfall comes with it. The `eager_input_streaming` field may be answered with a 400 response on this platform. When that happens, resend the request with the field left off.